Kwame, a technical writer, is exporting a troubleshooting guide from Notion. The guide hides answers inside collapsible questions, and his export must keep every answer attached to the right question.

Notion content is made of blocks, such as a `paragraph` or a `toggle`, whose children are hidden or shown. The Notion API reference in the notion-api skill of Anthropic's claude-tag-plugins repository says that a block nested under another block has this `parent`:

```json
{"type": "block_id", "block_id": "..."}
```

For an answer paragraph inside a toggle, the `block_id` value is the toggle's ID, which tells Kwame where the paragraph belongs. To reach the nested blocks, he calls `GET /blocks/{id}/children`, which lists direct children only, and recurses on any block that has `has_children: true`. The `page_size` for that call is at most 100.